**One profile for the Claude and Code tabs**

A single profile covers both the Claude tab and the Code tab in Claude Desktop on third-party (3P). The Code tab hosts the embedded Claude Code interface, which works with Claude Code settings, so the app does a conversion each time it launches a Code session and hands the result to the session. Values delivered as managed policy can still be displaced by Claude Code's own managed settings. The inputs to this conversion are the Claude Desktop on 3P configuration keys.